Enterprise Data Controls means that a Claude workspace stays on Anthropic-managed storage, where Anthropic stores encrypted copies of the workspace's prompts and responses. Such a workspace isn't on Enterprise Frontier Safeguards (EFS), the beta in which Sealed Safety Data is written to storage the customer owns. On Claude Platform, two measures still add control over the data: using a customer-managed key, and turning off Anthropic Human Review.